Priya is writing a desktop assistant that calls a video-transcoding tool on a Model Context Protocol (MCP) server. Her `tools/call` came back with an identifier instead of a finished file, and she wants to ask how the job is going.

That identifier is a task handle from the MCP Tasks Extension (SEP-2663, created 2026-04-27, status Final), which lets a server answer `tools/call` asynchronously. To check on the task, the client sends the JSON-RPC method `tasks/get`. Its `params` hold one field, the string `taskId`:

```json
{
  "jsonrpc": "2.0",
  "id": 2,
  "method": "tasks/get",
  "params": {
    "taskId": "786512e2-9e0d-44bd-8f29-789f320fe840"
  }
}
```

SEP-2663 is preserved as a historical record of the design as accepted and does not reflect later protocol changes. Priya should confirm the requirements against the current MCP specification and its changelog, which are authoritative.